**SECURITY.md in anthropics/k12-teacher-skills: how to report a vulnerability**

SECURITY.md is the security policy of the GitHub repository anthropics/k12-teacher-skills, which holds the source code and evaluation framework for the agent skills included with Claude for Teachers. Anthropic maintains the repository. According to the policy, Anthropic's security program is managed on HackerOne, and any validated vulnerability in the project's functionality should be reported through the HackerOne submission form. The form is located at https://hackerone.com/4f1f16ba-10d3-4d09-9ecc-c721aad90f24/embedded_submissions/new.